Seven kinds of scope can appear on a spend-limit row read through the Anthropic Terraform provider. Listed by attribute name, they are `workspace`, `user`, `usage_tier`, `seat_tier`, `rbac_group`, `organization_service` and `organization`. All seven are read-only variants of the `scope` attribute found in every entry of the `items` list that the `anthropic_effective_spend_limits` data source returns.

```hcl
data "anthropic_effective_spend_limits" "report" {}

output "workspace_scopes" {
  value = [for r in data.anthropic_effective_spend_limits.report.items : r.scope.workspace]
}
```